While building a customer-support chatbot for a furniture shop, a developer notices that resources a colleague created are missing from her terminal output. She signed in to `ant`, the Claude API's command-line tool, and clicked quickly through the browser prompts.

The workspace she picked is a likely explanation. The `ant` CLI keeps each sign-in under a profile, and the first `ant auth login` under a profile asks you to choose a workspace in the browser. Members of several Claude Console organizations choose the organization before that. The token that gets issued is scoped to the chosen workspace, so resources belonging to other workspaces stay invisible to the CLI.

To name the workspace directly and bypass the picker, she passes its ID while signing in under a new profile:

```bash
ant auth login --profile work --workspace-id wrkspc_01...
```